A platform engineer at a shipping company, Wei, already operates a search service inside the corporate network. He'd like lookups from Claude for Word and Claude for Excel to go through that service. The company reaches Claude through an LLM gateway.

Two configuration keys of the Claude for M365 add-ins work as a pair here. First, Wei adds the `web_search` slug to `disabled_features`, the key that turns off individual features. That removes the built-in web search and web fetch tools, whose queries are served by Anthropic's search provider. Second, he attaches his own search tool, from the server inside the network, through the `mcp_servers` key. With the built-in search disabled, the model uses the tool he provides, and search queries stay on infrastructure the company controls.

If `mcp_servers` is set in the manifest URL, it goes after `#`, never after `?`.